Fast mode is available for Claude Fable 5.2 in Messages API requests on the Claude API, through `speed: "fast"`. It is billed at $16 USD per million input tokens and $80 USD per million output tokens. Claude Opus 5.5 in fast mode is billed at $8 USD and $40 USD. Claude Mythos 5.2 supports fast mode in Messages API requests too, and on the Claude API its price matches that of Claude Fable 5.2's fast mode.